**Q: Once my iPad app authenticates with App Attest, does it get the whole Claude API, same as a regular key?**

No, its reach is narrower. App Attest is the method that lets an iOS or macOS app call Claude straight from the device. It gives the app a short-lived access token, and that token reaches Messages and token counting, within one workspace of your organization.

A Developer API key differs on both counts. It works with the APIs that call Claude, such as Messages, Files, and Managed Agents, and it can reach one workspace or several. Design the app's on-device calls around sending messages and counting tokens. With App Attest there is no key to create, copy, or rotate.